**Q: What's at the very top of the memo that `/ip-legal:clearance` writes?**

First comes the work-product header, which this skill from the ip-legal plugin in Anthropic's claude-for-legal repository takes from the `## Outputs` section of `~/.claude/plugins/config/claude-for-legal/ip-legal/CLAUDE.md`. The title follows, then a disclaimer saying that a "no obvious conflicts" result means the triage didn't find anything and does not mean the mark is clear. After that is a GREEN, YELLOW or RED triage result with a one-sentence reason. In the template, with the disclaimer paragraph omitted here, those lines read:

```markdown
[WORK-PRODUCT HEADER]

# Trademark Clearance — First Pass (NOT AN OPINION)

**Triage result:** [GREEN / YELLOW / RED — one sentence why]
```